One plan call up front, with zero mid-run interaction, is the multi-model shape that can pay when the executor in a Claude-powered app is constrained to be a cheap or non-Claude model. The executor is the model that performs the task. The strong model is called a single time, at the start, to plan, and the two models do not interact while the run is under way. An eval-driven cost search treats this as an exception worth a task-shape preflight, not as a guaranteed saving.